The opening events of a basic Claude Messages API text stream are mostly empty. The message begins with `"content": []` and `"stop_reason": null`, although it already reports usage such as `{"input_tokens": 25, "output_tokens": 1}`. The text block begins as `{"type": "text", "text": ""}`. Those two payloads belong to `message_start` and `content_block_start`. A stop reason such as `"end_turn"` and the cumulative `usage.output_tokens` count come near the end, in the `message_delta` event.